Setting `display` to `"omitted"` in the Claude thinking configuration hides the text of Claude's reasoning from users. `"omitted"` is one of the values that the `display` field accepts. It is the right tool when concealing that text is the only aim. Turning off thinking is a different action with a different effect: Claude answers with no reasoning first, and quality drops on multi-step tasks, so it is the wrong way to hide thinking text.